The owner of an online outdoor-gear shop asks Luis, the store's only developer, for an AI agent that helps customers shop. Luis writes Python and has begun sketching the project on an empty whiteboard.

He does not need to begin from nothing. For a shopping agent built with the Python version of the Claude Agent SDK, the starting point is the Claude for commerce reference implementation. It is a complete project, and the intended approach is to fork it and build from that copy. The same reference implementation is also where to begin for a merchant agent with the Python SDK, so Luis would return to it if the owner later asked for that kind of agent.